**Q: Does Claude read my entire medical history every time I ask it something through HealthEx?**

No. With the HealthEx connector, which links Claude to your personal health records, Claude retrieves only the data required to answer the specific health question you asked. For example, a prompt like "Help me understand my most recent lab results" leads Claude to pull what it needs for that question. Your full health record is left alone unless it's relevant to what you're asking.